A food-delivery company runs its restaurant-data tunnel on three clusters. One test call from Claude succeeded, and the engineer is tempted to mark all three as working.

One call's log line is evidence only for the install that logged it. When an MCP tunnel in Claude Enterprise runs on several clusters or hosts, read the proxy log on each, and have the organization member repeat the tool call until each one shows a new `request completed` line. On every Helm cluster using the name `mcp-tunnel`, run this within 2 minutes of a call:

```bash
kubectl -n mcp-tunnel logs -l app.kubernetes.io/component=gateway \
  -c mcp-proxy --prefix --tail=-1 --since=2m | grep "request completed"
```

The exception is a procedure that names the install to test. Research preview tunnels in claude.ai need release 3.0.0 or later.